A computer science student opens the code of a demo mail client, hoping to find where the chat's one-click buttons are defined and what such a definition must contain.

In Anthropic's Email Agent Demo these operations are called actions, and each one is a TypeScript file in `agent/custom_scripts/actions/`. The file has two exports. The `config` object defines the template's metadata and its parameter schema. The `handler` function executes the operation with the parameters that it is given. To do the work, the handler uses methods of `ActionContext`, which cover the email API, sending emails, calling AI and more. The two exports begin like this:

```typescript
export const config: ActionTemplate = {
  // metadata and parameterSchema
};

export async function handler(
  params: Record<string, any>,
  context: ActionContext
): Promise<ActionResult> {
  // work done with context methods
}
```